**How delta gets its value**

Delta, in the `/claude-api hillclimb` workflow for improving a Claude app on an eval, is the per-round gain below which a round counts as flat under the "until plateau" stopping rule. Its value is not picked freely. It comes from the noise floor, the amount the eval's score varies from run to run without a real change, which is measured before the loop begins. Delta has to be larger than that floor, because a threshold finer than the eval can resolve never fires honestly.